**Q: Patent law is basically harmonized, so a US claim chart from the ip-legal fto-triage skill should carry over to Germany or Japan, shouldn't it?**

No. The freedom-to-operate triage skill in Anthropic's claude-for-legal repository warns that the US claim chart (all-elements rule, doctrine of equivalents, prosecution history estoppel, §284/§289 damages) does not transfer to other patent systems. It lists these differences:

- **Germany:** utility models (Gebrauchsmuster), the Schneidmesser/Kunststoffrohrteil questions for the doctrine of equivalents, and bifurcated validity and infringement proceedings.
- **China:** utility models (shiyong xinxing), CNIPA examination and different claim construction.
- **Japan:** utility models, JPO examination and a narrower doctrine of equivalents.
- **Europe:** unified patent court (UPC) procedure as of 2023.